To go from a freshly created Claude Console organization to actually working with the Claude API or Workbench, one step has to come first: putting paid credit on the organization's balance. Anthropic calls that credit usage credits. The requirement covers both tools, so a developer who wants to begin with either one starts by buying usage credits for the organization.